Only people on the test user list can link their organizations to a new Linked billing app in the Claude Platform OAuth beta. Letting customers in requires publishing, and the Claude Console has two prerequisites that stop an attempt: client authentication must be configured, and every tab of the app must be free of unsaved changes. If you edited a redirect URI on the **Settings** tab and never saved it, for example, publishing stays unavailable. With both prerequisites met, go to the app's page and start the submission with **Submit for review**.